# Study cards: exact conditions in four Claude Code changes from November 2026

Each card states a claim about Claude Code 2.1.326 (November 16, 2026) or 2.1.327 (November 17, 2026), followed by a verdict.

**Card 1. "Code Mode can't be turned on while agent teams are enabled."**
False since 2.1.326, which added support for using the two together. One consequence affected existing users: those who had Code Mode on already found that sessions with teams on started in Code Mode.

**Card 2. "The 128,000-token continuation in 2.1.327 was a change for every model."**
False. It was reported for unrecognized models. On those, a long reply that was cut at 32,000 output tokens continued with a limit of 128,000.

**Card 3. "The Artifact tool reads an uploaded file however it is referred to."**
False. Version 2.1.327 let the tool read an upload by the address shown on the artifact's page, but other forms still fail. Most of them produce a message saying to read uploads one per call, by id.

**Card 4. "A mod's `Box` gained `wrap="clip"` in 2.1.326."**
False, because the option is on the wrong component. The release added `overflowX="scroll"` to a mod's `Box`. It added `maxLines` and `wrap="clip"` to a mod's `Text`.

**Card 5. "The Code Mode and mod changes came before the Artifact and long-reply changes."**
True. Code Mode with agent teams and the new mod options shipped in 2.1.326, one day before 2.1.327 delivered the other two.